`/semester-handoff`, a skill in Anthropic's legal-clinic plugin for law school clinics, loads its context from this directory:

```
~/.claude/plugins/config/claude-for-legal/legal-clinic/
```

It reads `CLAUDE.md` for the clinic profile, semester dates, practice areas and supervision style. It reads `deadlines.yaml` for all active deadlines, grouped by case, and `client-comms/[case-id]/log.md` for each case's communications history. The skill also uses the case files and intake summaries that the clinic maintains, along with the student roster.